**Q: Slightly annoyed: I tweaked the test inputs a few times, finally said yes, and `/claude-api build-eval` repeated the whole thing and asked again. Bug?**

That is intended behavior. When reaching a yes on the inputs or the grading method takes several rounds of back-and-forth, the workflow restates the final version in one message and confirms it once more before building on it. The reason is practical: after a series of refinements, both you and the assistant can easily lose track of what was actually agreed. You might remember dropping a group of cases that the assistant still has on its list. Read the restated version, correct anything that differs from what you meant, and confirm it.